**Last season's files and this season's key**

Through the spring, a wedding-planning assistant accumulated sessions and uploaded seating charts on Claude Platform. In summer the developer connects the company's own encryption key and drafts a team note saying that everything is now under it. The note needs correcting.

Customer-managed encryption keys (CMEK) apply going forward: the key protects only data written after it takes effect. Prior chats, files, and sessions stay under Anthropic's key and aren't re-encrypted, so the spring seating charts remain encrypted as before. The dividing line is the moment the key takes effect, which may come later than the moment it is attached. On Claude Platform and Claude Platform on AWS, a workspace already in use can need up to a day, and data written in that period also stays under Anthropic's key.